Latency jumps just after a rollout. A hand-applied fix disappears a few hours later. A canary passes while the full ramp misbehaves, or the ramp halts between two steps. The pipeline still reports "in progress" long after a deploy should have finished. The feed announcing deploys goes silent although changes are clearly landing, or deploys cease without anyone being told. These five kinds of trouble (regressions in latency or error rate, self-reverting config, misbehaving ramps, stuck deploys and notification silence) are the symptoms handled by `deploy-rollout.md`, the example triage reference in the On-Call Kit (anthropics/oncall-kit).